**Side by side: Agent Skills in the Messages API and in Managed Agents**

Two products on Claude Platform accept Agent Skills (packages of instructions, metadata and optional resources that Claude uses when relevant), and each is configured differently.

| | Messages API | Managed Agents |
| --- | --- | --- |
| Where Skills are declared | `container.skills` | The agent's `skills` array |
| Details | Each Skill is listed by `type` and `skill_id`, and the code execution tool must be included | Skills can instead be loaded from a GitHub repository mounted on the session |

In the Messages API, listing the Skills is half of the setup. Skills run inside the code execution tool's container, which is why that tool has to accompany `container.skills`. A Managed Agents developer chooses between two routes: attach skills to the agent, or mount a GitHub repository on the session and load them from there.

Agent Skills also require a supported model. The supported model IDs, grouped by family, are:

- **Fable:** claude-fable-5-2, claude-fable-5-1, claude-fable-5
- **Mythos:** claude-mythos-5-2, claude-mythos-5-1, claude-mythos-5, claude-mythos-preview
- **Opus:** claude-opus-5-6, claude-opus-5-5, claude-opus-5, claude-opus-4-8, claude-opus-4-7, claude-opus-4-6, claude-opus-4-5-20251101
- **Sonnet:** claude-sonnet-5-6, claude-sonnet-5-5, claude-sonnet-5, claude-sonnet-4-6
- **Haiku:** claude-haiku-5-5, claude-haiku-4-5-20251001

Two of the twenty IDs, claude-opus-4-5-20251101 and claude-haiku-4-5-20251001, carry a date suffix.